**Briefing: the Vanta connector plugin in the Claude marketplace**

*What it is.* The Vanta connector is a plugin listed in the Claude marketplace on claude.com. With it, users can read from their trust management program within Vanta and also manage that program.

*What decides the toolset.* Tools are the named operations that the plugin makes available. Two things determine which ones a person can use: the features that the connected organization has enabled, and that user's own permissions. A tool's appearance in the marketplace listing therefore does not guarantee that every user gets it.

*One family of tools.* Several of the listed tools concern the answer library, the knowledge base and tags:

- For the answer library: `addAnswerLibraryTags`, `addPendingAnswerLibraryQuestionAnswers` and `approvePendingAnswerLibraryQuestionAnswers`.
- For the knowledge base: `addKnowledgeBaseResource` and `addKnowledgeBaseTags`.
- For tag categories: `addTagsToCategory` and `createTagCategories`.

Pending answer library question answers show up in two separate tool names, one beginning with `add` and the other with `approve`. The word "Tags" appears in three of the `add` names: one for the answer library, one for the knowledge base and one for a category.

*The caution attached to the listing.* The Vanta connector's page tells users, "Only use plugins from developers you trust." It gives the reason as well. Anthropic does not control which tools developers make available, and it cannot verify that those tools will work as intended or that they won't change.